Explain enough for a limited project to succeed, and come away with better context for the next iteration: that is how a trainee developer can be brought into a large codebase. After decades of training lab members, Brendan MacLean knew this approach from onboarding undergrads, grad students and postdocs at the University of Washington's MacCoss Lab. He decided to use the same method to introduce Claude to Skyline, the lab's protein analysis software, through Claude Code.